**Q: IdP connection deleted. Where do I find which groups had which seat tier in Claude?**

Check `seat_tier_mappings_removed` on the `org_idp_connection_deleted` activity, which the Claude Compliance API returns from `GET /v1/compliance/activities`. That activity records the removal of an identity provider (IdP) connection from the parent organization, and this optional array lists the group-to-seat-tier mappings that were removed with the connection.

An entry has four fields: `idp_group_name`, `seat_tier` (the seat tier that members of the group were given), `organization_uuid` and `organization_id`. Of these, `organization_uuid` is optional and can be null. Group-to-role mappings are not in this array; the same activity reports them separately in `role_mappings_removed`.

```
GET /v1/compliance/activities?activity_types[]=org_idp_connection_deleted
```